The finance director asks a support operations manager a blunt question before approving new tooling: can an AI system cut costs without making customers unhappier? The manager looks for published numbers and finds Anthropic's case study of Assembled, whose AI agent and copilot, Assembled Assist, relies on Claude. According to that case study, Assist with Claude increased customer satisfaction by 20% while decreasing support spend. It achieved an over 50% reduction in escalations, and it improved cases solved per hour by more than 30%. It also automated over 50% of cases while maintaining 90%+ customer satisfaction. The manager can present these as results reported in Anthropic's case study, covering satisfaction, spend, escalations, productivity and automation together.